**Page size when listing memories**

A page of results from a memory store contains up to 20 items unless another size is requested, and the size can range from 1 up to 100. Directory markers (`memory_prefix` items) use up slots just as actual `memory` items do. Requests that ask for memory content with `view=full` are held to 20 items per page regardless. The query parameter that sets this page size is `limit`, on the Claude API's beta List Memories endpoint, `GET /v1/memory_stores/{memory_store_id}/memories`.